**Q: I run platform engineering. Can I push one set of Claude Code instructions to every repository in the organization without developers switching it off?**

A: Yes, with a centrally managed CLAUDE.md, the markdown instruction file that Claude Code reads. Anthropic describes it as the option for standards that must apply to every repository in the organization, and gives security policies and compliance requirements as examples.

You can deploy the file to developer machines via MDM or config management. Individual settings can't exclude it. That sets it apart from team CLAUDE.md files in a monorepo, which developers can skip with the `claudeMdExcludes` setting.